**Q: To test my Claude RAG app, I just check whether the final answers are correct. That covers everything, right?**

It covers only half of what the Claude Cookbook recommends. Its retrieval augmented generation (RAG) guide, published July 2, 2024, says it is critical to evaluate two things separately: the retrieval system, which picks the document chunks for a question, and the end-to-end system, which produces the final answer.

The guide's evaluation dataset supports both. Each question comes with the chunks that retrieval is expected to return and with a correct answer, so the retrieved chunks and the final answer each have something to be compared against. The guide reports average precision, recall, F1 score and mean reciprocal rank (MRR) in addition to end-to-end accuracy.